**What matcher do I put on `MessageDisplay` so it also cleans up tool output and my own prompts?**

None will do that. Claude Code's `MessageDisplay` event, which lets a hook replace text as it is shown on screen, doesn't support matchers. It fires for every assistant message that streams text. A message without text, such as a response consisting only of tool calls, doesn't trigger it.

The hook receives assistant message text only. Tool results and the text you type never pass through it and render unchanged. If you want to transform only some messages, that logic belongs in your script, which can omit `displayContent` to display the original text.